Driving Unreal Editor from a terminal session, instead of switching over to the editor for each change, is the purpose of one listing in the claude.com plugin marketplace. The link between Claude Code and the editor runs over MCP, short for Model Context Protocol. The Claude Code plugin that provides this direct control is called Unreal Engine Skills.